Ticket Tailor, the event ticketing plugin in the Claude marketplace, works with checkout forms through four listed tools:

```
checkout_forms_get
checkout_form_elements_get
checkout_form_element_by_id_get
checkout_form_element_update
```

One name refers to the forms themselves and the other three refer to form elements. Three of the four end in `_get`, and the remaining one, `checkout_form_element_update`, is named for updating an element.